**Q: Am I right that the Small Business plugin's lead-finder skill leaves a company on my list even when it can't find anyone's name there?**

That's correct, provided the company is a good fit. Anthropic's lead-finder skill tells Claude that when a contact cannot be found, it should keep the company and mark the contact unknown. Dropping a good-fit company over a missing name is ruled out, and the reason given is that the business owner may already know them. A row in your list can therefore show a matching company with the contact marked unknown, and you may be able to supply the name from your own acquaintance with the business.